**Ten minutes to tidy up**

After a year of experimenting, a game designer named Kofi has a dozen add-ons wired into his AI assistant. He cannot remember installing half of them, and he has time for only one cleanup task today.

His add-ons are local Model Context Protocol (MCP) servers, programs that his MCP client launches on his machine with his account's privileges. If he does only one thing for their security, it should be this:

1. Open the client's MCP configuration.
2. Remove the servers he no longer uses.
3. For each remaining server, make sure he knows where it comes from.
4. Make sure each remaining server's version is pinned.

This step comes first because the other defenses build on knowing what is actually running. Pinning has a limit: it does not stop a server from changing its tool definitions after approval.